A business can rely on several outside platforms for Model Context Protocol (MCP) services and still advertise them from its own domain. In the SEP-2127 example (proposal created 2026-01-21), a reservations SaaS exposes an MCP Server Card, a pre-connection metadata document, for every restaurant it hosts, and a jobs SaaS does the same for every entity it hosts. Restaurant A then advertises its two cards in an AI Catalog, the domain-level discovery mechanism, at `restaurant-a.com/.well-known/ai-catalog.json`.